**Q: Can I point Claude for Desktop at my MCP server with something short like `./weather`? I'm on Windows, if that matters.**

No, the path to a Model Context Protocol (MCP) server in `claude_desktop_config.json` has to be absolute. Running `cd` in Windows Command Prompt prints it, and `pwd` does the same job on macOS and Linux. Windows does matter for how you write it: in the JSON path, use double backslashes (`\\`) or forward slashes (`/`). A Python server run with `uv` looks like this on Windows:

```json
{
  "mcpServers": {
    "weather": {
      "command": "uv",
      "args": [
        "--directory",
        "C:\\ABSOLUTE\\PATH\\TO\\PARENT\\FOLDER\\weather",
        "run",
        "weather.py"
      ]
    }
  }
}
```

Replace the placeholder with the real location of your `weather` project folder.